**Q: What do I pass to `/law-student:cold-call-prep`? Case name only?**

A case name works, but it isn't the only input. The cold-call-prep skill in the Law Student plugin (anthropics/claude-for-legal) accepts a case name, pasted case text, or a path to the reading. Its argument hint reads:

```
argument-hint: "[case name, or paste case text, or path to reading]"
```

The skill's description also says when it should be used: when the user says "prep for class tomorrow", "cold call [case]" or "what might [professor] ask on", or points at assigned reading. Pasting the text is the stronger choice, because with a name alone the skill has Claude mark questions `[UNCERTAIN]` where it isn't sure of the case details.